**Who is Graham Walker, the doctor in Anthropic's Claude Code healthcare webinar?**

Graham Walker, MD, is an emergency medicine physician and a co-founder of MDCalc and Offcall. He is a featured speaker in Anthropic's on-demand webinar "Claude Code for Healthcare: How Physicians Build with AI," which presents him as one of the healthcare professionals using Claude Code to build clinical applications without an extensive coding background. He shares the speaker list with the cardiologist Michał Nedoszytko, MD, PhD, and with Daisy Hollman of Anthropic's Claude Code team.